**Editing `@Claude` into a Slack message**

An edit that adds `@Claude` to a Slack message you already sent doesn't trigger a response from Claude Tag. It is one of the cases where a message contains a mention and still gets silence. To get a reply, delete the message and send a new one that includes `@Claude` from the start.